**Extracting a title, an author and topics from an article**

Pulling an article's title, author and key topics out with Claude on Amazon Bedrock calls for a tool with one input field per value. Title and author are strings. Topics form a list, declared as `{"type": "array", "items": {"type": "string"}}`. Listing every field under `required` marks all three as needed. Given the description "Extracts key information from an article", the finished example tool, written here in Python, is named `article_details`:

```python
fields = {
    "title": {"type": "string", "description": "The title of the article"},
    "author": {"type": "string", "description": "The author's name"},
    "topics": {
        "type": "array",
        "items": {"type": "string"},
        "description": "List of key topics mentioned"
    }
}

article_details_schema = {
    "toolSpec": {
        "name": "article_details",
        "description": "Extracts key information from an article",
        "inputSchema": {
            "json": {
                "type": "object",
                "properties": fields,
                "required": ["title", "author", "topics"]
            }
        }
    }
}
```